"Read-only by default" is a design rule in the security reference of Anthropic's `build-mcpb` skill, part of the `mcp-server-dev` plugin. It asks local MCP servers to split read and write into separate tools, because most workflows only need read and a read-only tool cannot be weaponized into data loss. The reference illustrates the split with four tools:

```
list_files   ← safe to call freely
read_file    ← safe to call freely
write_file   ← separate tool, separate scrutiny
delete_file  ← consider not shipping this at all
```